**Letting application code do Claude's arithmetic**

A developer who wants the arithmetic in a user's question computed by program code can hand Claude a calculator tool. The flow has three parts: Claude turns the question into an expression, a Python function in the application evaluates it, and the result returns to Claude for the final reply. A worked example of this pattern on the Claude API appears in the Claude Cookbook under the title "Using a calculator tool with Claude", dated April 3, 2024.